"Claude Cowork in an Hour: Where do I start?" is an on-demand Anthropic webinar, and one of its lessons concerns access to a user's own material. It teaches viewers how to give Claude access to their actual work, and Anthropic names Drive, email and Slack as examples of where that work sits. The stated reason is that Claude then works with real context and is not guessing.